**Getting the setup token into the cluster for an MCP tunnel on Helm (Claude Enterprise)**

*An Owner gave me a setup token so I can replace the CA that setup created. How do I load it into Kubernetes? An old Secret may still be around.*

Delete any existing `tunnel-setup` Secret, then create it again, pasting the token at the prompt:

```bash
kubectl -n mcp-tunnel delete secret tunnel-setup --ignore-not-found
(
  printf 'Setup token: '; read -rs TOKEN; echo
  [ -n "$TOKEN" ] && printf %s "$TOKEN" |
    kubectl -n mcp-tunnel create secret generic tunnel-setup \
      --from-file=setup-token=/dev/stdin
)
```

`read -rs TOKEN` takes the token without displaying it, and the pipe hands it to `kubectl` on standard input. Success prints `secret/tunnel-setup created`. If your install has a different name, substitute it for `mcp-tunnel`.